**Q: The Microsoft 365 plugin for Claude is just a document search, right? Nothing for mail or calendars?**

No, documents are only one of three areas. The Claude marketplace listing for the Microsoft 365 plugin describes these uses:

- **Documents:** search and analyze documents across sites and libraries.
- **Email:** review email threads and communications.
- **Calendar and chat:** extract insights from calendar and chat data.

So mail and calendars are both included, and chat data is covered too. The plugin does this work across the four services it connects to Claude, which are SharePoint, OneDrive, Outlook, and Teams.